A storage administrator would like a fingerprint for each file Claude created in chats, so she can spot likely duplicates without downloading anything. Her current method is to fetch every file and hash it herself.

The Claude Compliance API can often supply the hash directly. A call to `GET /v1/compliance/apps/chats/generated-files/{claude_gen_file_id}` returns metadata for a file the assistant created via tool use, and the response includes `md5`, the MD5 hash of the stored file written in lowercase hex.

The field isn't guaranteed: `md5` is null when no stored hash is available. Her script should compare hashes only when a value is present, and keep her own hashes in lowercase hex to match. For files with a null `md5`, the sibling `/content` endpoint still downloads the bytes.